Building on an unratified standard means that it may change and that problems may still be undiscovered. The Model Context Protocol accepted this maturity risk for URL-based client registration: at the time, the platform Bluesky had implemented the mechanism, with little wide adoption beyond it. The authors said that they intended to align MCP with subsequent drafts and an eventual final standard while minimizing breakage for existing implementations. The draft was `draft-parecki-oauth-client-id-metadata-document-03`, on OAuth Client ID Metadata Documents, and the proposal that weighed the risk was SEP-991, created on 2025-07-07 and kept as a historical record of the accepted design.